**Q: Someone types "hi" into our Claude Fable 5.2 chatbot and it thinks before answering. I added "answer directly, don't deliberate" to the prompt and nothing changed. Why?**

Both observations are expected. At `high` effort and above, Claude Fable 5.2 thinks ahead of almost every reply, greetings included, and `high` is the default on the Claude API. As for your instruction, Anthropic's testing found that telling the model to answer directly without deliberating didn't stop it from thinking at `medium` effort and above.

The control that works is the effort level, which sets how much the model thinks. When basic requests are slow or cost more than you'd like, run those turns at a lower effort.